# Raw Recording and Cloud Recording Compared for Zoom Linux Bots

A bot built with the Zoom Meeting SDK for Linux can end up with meeting content in two ways. The `meeting-sdk/linux` skill, part of the partner-built Zoom plugin for Claude in anthropics/knowledge-work-plugins, covers both. It applies when a visible bot joins a real Zoom meeting, when that bot records raw media on its own, or when it sets off a Zoom-managed cloud-recording workflow after joining.

| | Raw recording | Cloud recording plus webhooks |
|---|---|---|
| Who holds the output | The bot owns the media | Zoom manages the assets |
| Formats | PCM audio and YUV video | MP4, M4A and transcript assets |
| Choose it when | The bot must own the media or feed an AI pipeline directly | The assets are required after the meeting |

On the raw side, the SDK's data access is specific: video arrives as YUV420, and audio arrives as PCM at 32kHz. An AI pipeline fed directly by the bot receives media in those forms.

On the cloud side, the bot's part is to trigger the workflow once it has joined. The recording files and transcript are Zoom-managed, and webhooks come into play for retrieving them after the meeting.

For fuller designs, the skill keeps production architectures in `concepts/high-level-scenarios.md`. That file has four scenarios: a bot for transcription, a bot for recording, an AI meeting assistant, and a bot for quality monitoring.